# Questions and answers: deletes in the new projects experience

These answers concern the Compliance API for Claude Enterprise and claude.ai projects with `is_coordinated: true`. Such a project is one ongoing conversation with a thread per task, and it holds remote sessions. A classic project bundles chats instead.

**What does Delete project take with it?**
The project's remote sessions, its attachments and the memory that Claude keeps for it are deleted together with the project. A running session stops. The API ceases to return these after the call succeeds, and erasure of the stored content follows. Some content can still remain.

**Can one attachment be removed while the project stays?**
Yes. Send the file's current ID to Delete file, after exporting the file if you must keep it. On success the file disappears from the API and its stored content is then erased.

**Will the response say which chats were affected?**
It will not. Chats of an upgraded classic project and chats opened from a Cowork session can both be affected, whichever project they belong to, if any.

**Why would an old chat stop accepting messages?**
Upgrading a classic project shifts most of the owner's cloud sessions in it to the new project, and Delete project can delete some of those. A chat that loses its session remains readable through Get chat messages, but new messages may be refused and content held only by the session may be lost. Use Delete chat to delete it.

**Is a chat opened from Cowork safe?**
Do not count on it. If the owner opened it from a Cowork session that the delete removes, it can stop taking messages and may not remain afterward.